What an organization wants to keep apart suggests how it should lay out its Claude Platform workspaces. Keeping tests away from live traffic calls for environment separation into development, staging and production. Allocating costs to groups and controlling their access calls for team or department isolation. Tracking usage and costs for each product on its own calls for project-based organization, with a workspace for each project or product.